The cold-start interview in Anthropic's privacy-legal plugin (repository anthropics/claude-for-legal) aims to learn how one particular privacy team works. It covers which regulations actually apply to the team, what it will and won't agree to in a DPA (data processing agreement), and what a good PIA (privacy impact assessment) looks like there. The skill says privacy practices "vary wildly by company", so the interview works out which kind of company it is dealing with before anything else. Its example is that a B2B SaaS processor has almost nothing in common with a consumer app controller.